A backend developer at a logistics startup posts a chat alert whenever the company's automatic API top-up settings change. His first version prints the raw numbers with a currency sign, and the amounts look far too large.

The alert reads `prepaid_auto_recharge_updated` activities from Claude's Compliance API endpoint `GET /v1/compliance/activities`. This type records updated auto-recharge settings for an API prepaid organization and can include two numbers. `target_amount` is the target recharge amount, and `threshold_amount` is the amount that triggers a recharge. Both are expressed in minor units, the small subdivision of a currency, so his code must convert them before showing them as ordinary money amounts.

Either field may also be absent or null, because both are optional and nullable. The alert needs a fallback message for those cases instead of doing arithmetic on a missing value.